# Code review: a Python parser for Compliance API activity records

These Python functions process parsed JSON records from `GET /v1/compliance/activities`.

```python
def describe_federated(actor):
    return actor["provider"]["account_id"], actor["subject"]

def describe_failure(activity):
    email = activity["migrated_user_email"]
    return email, [LABELS[r] for r in activity["failure_reasons"]]
```

**Comment 1: `account_id` belongs to AWS only.** A `federated_actor`, an external identity asserted by a trusted provider with no Anthropic-provisioned account or service account, has a `provider` of type `aws`, `azure`, `gcp` or `oidc`. AWS gives `account_id` plus `signed_principal` (the AWS-signed ARN of the IAM principal that requested the token), Azure gives `subscription_id` and GCP gives `project_number`. Each identifies the cloud account the organization is bound to.

**Comment 2: OIDC can lack an issuer.** With a customer-registered OIDC federation issuer, the optional `issuer` URL is null when the credential failed verification.

**Comment 3: `subject` is optional and nullable**, as are `ip_address` and `user_agent`. Its form varies by provider.

**Comment 4: the email is guaranteed only on `account_migration_started`.** On `account_migration_failed` and `account_migration_completed`, `migrated_user_email` and `migrated_user_id` may be absent or null.

**Comment 5: `failure_reasons` is optional and can gain values.** Unrecognized ones count as a generic failure. `LABELS` needs no entry for `"unspecified"`, which is never emitted.

```python
KEY = {"aws": "account_id", "azure": "subscription_id",
       "gcp": "project_number", "oidc": "issuer"}

def describe_federated(actor):
    p = actor["provider"]
    return p.get(KEY.get(p.get("type"))), actor.get("subject")

def describe_failure(activity):
    reasons = activity.get("failure_reasons", [])
    return (activity.get("migrated_user_email"),
            [LABELS.get(r, "generic failure") for r in reasons])
```